A finance manager helping her company's sales team objects to their prospect briefs. She would judge profitability by EBITDA or net income and asks why only one other measure appears.

The Sales / Business Development tear sheet in the partner-built S&P Global plugin (GitHub repository anthropics/financial-services) makes that choice deliberately. Its reference file holds that gross margin, not EBITDA and not net income, is the right single profitability metric for a sales audience. It gives two reasons. Gross margin is intuitive, explained as "how much they keep after direct costs", and it signals business health without requiring finance literacy.

The Financial Snapshot table therefore carries a "Gross Margin %" row as its one profitability signal, beside revenue and employees. For anyone who needs deeper financials than that, the reference points to the equity research version of the tear sheet.